A sales rep preparing to approach an account can use a concise summary of that account, a view of its key strategic initiatives, recommendations for positioning the product based on those initiatives, and suggestions of key decision makers to contact. Those four items are what Claude generates from the account information it analyzes in the AI sales assistant from Tome, as listed in Anthropic's customer case study.